**Which text box does the Claude Tag `settings` object write?**

Text sent as guidance in a channel's `settings` object through the Claude Tag API, a beta for Claude Enterprise organizations, corresponds to the field that claude.ai calls Channel instructions. It isn't a Bundle's instructions, which sit outside the six Claude Tag settings and carry the plain label Instructions in claude.ai. The similar names are easy to confuse: the API field `instructions` matches the longer label.